The AfterShip Post-Purchase plugin, which connects a user's AfterShip data to Claude, lists five tools for shipments:

- `list_shipments`
- `get_shipment`
- `update_shipment`
- `retrack_shipment`
- `mark_shipment_status`

Two further tools, `list_tracking_filter_options` and `get_field_options`, are also provided. The plugin's Claude marketplace listing says that Claude can correct shipment records, retrack stalled parcels, and mark a final delivery status with the user's confirmation.